**Q: Vendor has "Inc." in its name. My understanding is that the tax-season-organizer skill still keeps it in view for 1099s. Correct?**

Correct. The skill's gotchas.md file, part of Anthropic's small-business plugin, says corporations are generally exempt from 1099-NEC requirements, but that S-corps and some professional corporations are exceptions. It therefore tells Claude not to exclude a vendor from the 1099 list automatically on the strength of "Inc." in the name, and to flag it for the accountant with a note.

The sample note uses a made-up vendor: "Smith Consulting Inc. — USD 4,500. Corporations are generally exempt from 1099-NEC requirements, but confirm with your accountant (S-corps and some professional corps are exceptions)."